**Claude Code can explain itself**

Claude Code takes questions about its own capabilities in the same terminal session used for coding work. A user types the question as an ordinary prompt, for example:

```text
what can Claude Code do?
how do I create custom skills in Claude Code?
can Claude Code work with Docker?
```

For help without leaving the session there are two routes. One is the `/help` command, typed inside Claude Code after it has started. The other is a "how do I" question in natural language.